`<thinking>` tags wrapped Claude's reasoning in the text block that preceded the `cancel_order` tool call in the sample output of the Claude Cookbook customer service agent recipe (published April 3, 2024; Python `anthropic` SDK; model set to `claude-opus-5-5`). The text named the relevant tool, noted that it needs an `order_id` parameter, and confirmed that the user had supplied one:

```
<thinking>
The relevant tool to cancel an order is the cancel_order function.
This function requires an order_id parameter.
The user provided the order ID "O1" in their request, so we have the necessary parameter to call the cancel_order function.
</thinking>
```